**Q: I don't have a photo of a creator to star in my QuickDesign video. What happens then?**

Claude asks before it generates anything. When no avatar image comes with a request for a UGC (creator-style) video, the QuickDesign CLI skill (`quickdesign` in anthropics/claude-plugins-community) has Claude call the `AskUserQuestion` tool with three options: upload a creator headshot, pick from the QuickDesign avatar library of 5,000+ portraits, or proceed with a creator described in prose, which carries a risk of a synthetic look. If all you provided was a brief, Claude recommends picking from the library. Had you supplied a creator image, it would be passed as its own `--reference-image` and labelled `@Image2`.